**The versions array in List Code Artifacts**

`versions` is an array on each Artifact returned by List Code Artifacts (`GET /v1/compliance/apps/code/artifacts`) in Anthropic's Compliance API. It covers up to roughly 20 of the most recently published versions, as metadata only. Every entry has `id`, `created_at` and `name`. In the sample response, the opaque version ID also appears as the Artifact's `published_version_id`:

```json
"published_version_id": "1741803761-9f3a",
"versions": [
  {
    "id": "1741803761-9f3a",
    "created_at": "2025-03-12T18:22:41.123456Z",
    "name": "Team dashboard"
  }
]
```

For a Claude Doc or a Claude Sheet the array is empty.